**Question two: getting whatever they ask for**

The second question in classifying a Claude Platform offering as promptable or non-promptable asks whether end customers (your own customers) can get back whatever they ask for. Yes means that output is open-ended: they can get Claude to produce almost anything, such as code, essays, or a video of any scene. No means that output is limited: they receive only what your product allows, such as listings from your catalog or answers about their own bookings. Your product has to enforce the limit for a "no" to count.